Answers in a tutoring app sometimes begin and then freeze mid-sentence. Its developer tried setting the idle limit to one minute and saw no change.

Claude Code's stream watchdog covers this case: it aborts a request when the response headers have arrived but the body stops streaming. It is on by default for all providers. Its timeout, `CLAUDE_STREAM_IDLE_TIMEOUT_MS`, defaults to `300000` milliseconds and is clamped to that minimum, which is why the one-minute value had no effect. The timeout can be raised but not lowered.

In the Python Agent SDK, both controls go through `ClaudeAgentOptions.env`:

```python
from claude_agent_sdk import ClaudeAgentOptions

longer = ClaudeAgentOptions(env={"CLAUDE_STREAM_IDLE_TIMEOUT_MS": "600000"})
disabled = ClaudeAgentOptions(env={"CLAUDE_ENABLE_STREAM_WATCHDOG": "0"})
```

The first allows ten minutes of idle time, and the second turns the watchdog off.